**How is a `/hiring-review` supposed to end? Does Claude just hand over the memo and stop?**

No. The `/hiring-review` skill, part of the employment-legal plugin in Anthropic's claude-for-legal GitHub repository, tells Claude to close each review with a next-steps decision tree, which is a set of options for what to do next. The tree is defined in the `## Outputs` section of the plugin's CLAUDE.md configuration file, stored at:

```
~/.claude/plugins/config/claude-for-legal/employment-legal/CLAUDE.md
```

The skill states the division of labor in one line: "The tree is the output; the lawyer picks." Claude is instructed to lay out the branches after reviewing the offer letter, and the choice among them belongs to the lawyer.